When does an organization's prioritized access to the Claude API run out? It lasts through the contract end date of a term that runs for a month, a quarter, half a year, or a full year (1, 3, 6, or 12 months). Buying another term is not possible, because Anthropic has ended sales, and organizations that need guaranteed capacity are asked to contact sales. This term is the duration of a Priority Tier commitment, part of the legacy service tiers feature.